**Error Handling best practices in advanced-workflows.md**

advanced-workflows.md, a reference file in the command-development skill of the plugin-dev plugin (anthropics/claude-plugins-official), includes an "Error Handling" list of five best practices for Claude Code slash-command workflows:

1. **Fail fast**: detect errors early.
2. **Clear messages**: explain what went wrong.
3. **Recovery options**: provide clear next steps.
4. **State preservation**: keep state for recovery.
5. **Rollback capability**: support undoing changes.